Claude Fable and Claude Mythos run in parallel: each family has a 5.2, a 5.1 and a 5. All six models offer a 1M-token context window and 128K max output on the Claude API. Fable's aliases are `claude-fable-5-2`, `claude-fable-5-1` and `claude-fable-5`. The Mythos models at the same versions, `claude-mythos-5-2`, `claude-mythos-5-1` and `claude-mythos-5`, differ in status, since only verified organizations may use them.